# Plugin state in Claude Code: what lives locally and what an organization sets

Some Claude Code plugin state sits on your machine, and some comes from your organization. Knowing which is which tells you who can fix a problem.

**The local registry.** The plugin marketplaces you have added are stored in `~/.claude/plugins/known_marketplaces.json`. Plugin commands that depend on it, such as `claude plugin install`, fail if Claude Code can't use the file. You can repair, delete or reset it yourself.

**Marketplaces declared in settings.** User settings and managed settings can declare marketplaces under `extraKnownMarketplaces`. If you delete the registry or reduce it to `{}`, Claude Code registers those marketplaces again. This happens the next time you start it in a folder you have trusted.

**Plugins your organization requires.** A plugin synced from claude.ai can be marked as required by the organization. Neither `claude plugin disable` nor the **Installed** tab of `/plugin` can turn it off. The attempt ends with this message, no change is saved, and the plugin stays on:

```text
Plugin "<name>@synced" is required by your organization and can't be disabled here. Contact your admin to change it.
```

The protection extends to dependencies. Disabling a plugin that a required plugin depends on is also refused, and the message names the required plugin that needs it.

The required status is changed on claude.ai by an Owner of the organization. The place is the plugins page in **Organization settings**: https://claude.ai/admin-settings/skills?tab=inventory.